The complete example in the Node/TypeScript MCP Server Implementation Guide (SDK v2) is one TypeScript file that implements an MCP (Model Context Protocol) server for a placeholder "Example API". The guide belongs to the mcp-builder skill in Anthropic's anthropics/skills repository. The server registers two tools, `example_search_users` and `example_get_user`, and supports two transports: it serves stdio by default and switches to Streamable HTTP when the environment variable `TRANSPORT=http` is set. Its header comment states this:

```typescript
/**
 * MCP server for the Example API.
 * Serves stdio by default, Streamable HTTP when TRANSPORT=http.
 */
```